**Briefing: seven principles for choosing a scientific problem**

Anthropic's bio-research plugin contains a skill file called Intuition Pumps for Scientific Problem Ideation, which guides Claude in helping scientists generate research ideas through systematic prompts known as intuition pumps. The file lists seven key principles to remember.

**Reversal of Polarity.** Ideas deserve skepticism rather than reverence. The skill's wording is, "Look for flaws before falling in love."

**Comparison Shopping.** A scientist should develop multiple ideas in parallel, because the act of comparing them improves decision-making.

**Fix One Parameter at a Time.** Constraints engender creativity, according to the skill, but too many constraints prevent it.

**Think in Ensembles.** What the scientist picks is a family of possible projects, not a single path, and flexibility is therefore essential.

**Balance Logic and Technology.** Novel biology has two possible origins: new tools, or the clever application of tools that already exist.

**Systematic Over One-Off.** The skill holds that high-throughput and systematic approaches often reveal more than single observations do.

**Dynamic Over Static.** Because biological systems are dynamic, a project should ask how it can capture a process instead of a snapshot.

The first two principles concern how a scientist judges ideas. The third and fourth concern how tightly a project is defined at the start. The last three concern the kind of science that the project does.